**Getting a normal reply instead of a command result (Claude Agent SDK)**

A Claude Agent SDK query that begins with a slash can come back with a conversational answer from Claude and no failure, having consumed a model turn. This happens when the name matches neither a session command nor a Claude Code built-in: the text is forwarded as a regular message, with a note saying the command didn't run. Claude Code versions earlier than v2.1.274 handled the case differently, skipping the model and returning the result `Unknown command: /<name>`.